**One huge memory file is flooding my context on every read**

*Hi! First agent project here. Claude kept appending to a notes file with the memory tool, and now each time it opens the file the whole thing comes back. Can I do anything?*

Yes, because your application carries out every memory tool file operation, and size control is part of that job. Keep track of how big each file under `/memories` is, and enforce a ceiling on how far a file may grow. Reads can be limited as well: consider setting a maximum number of characters that the `view` command, which reads memory files, sends back in one result. Claude can then page through the remainder of a long file with `view_range`.